**`~~ATS` in the HR plugin**

`~~ATS` is the placeholder for an applicant tracking system in the HR plugin of Anthropic's knowledge-work-plugins repository, standing for whichever such tool the user connects. The plugin includes no MCP (Model Context Protocol) server for this category. It lists four products as options: Greenhouse, Lever, Ashby and Workable. As with the plugin's other categories, any MCP server in the category works.